**New to async tools here. With a lint job and a deploy check both in flight, how do I show the lint outcome the moment Claude has read it?**

Give Claude a tool whose job is sending the user a message, such as `send_to_user`. Async tools on the Messages API let you answer a slow call with `status: "running"` and deliver the result later. When lint finishes first, Claude can summarize it and then call `wait` for the deploy check. That summary is text before a tool call, and on some Claude models such text can come back as a `thinking` block, empty at the default `thinking.display`. With a messaging tool available, the report can arrive as a tool call that your application displays. Anthropic's sample `send_to_user` tool isn't specific to one model.